**Questions from a new engineer about duplicate and overflowing domain entries**

These answers concern the Claude Tag API (beta, Claude Enterprise organizations only, header `anthropic-beta: experimental-claude-tag-2026-10-21`). A domain entry belongs to a Bundle and allows or blocks hosts.

*I reversed the order of the hosts in `match.hosts` and still got a `409`. Why?*

The code `domain_already_exists` means that the Bundle has another entry whose `match` and `action` equal yours. List order within `match` plays no part in that test. In C# and Go, look for `Match` and `Action`. In Rust, `match` is `request_match`.

*How do I find the entry that I collided with?*

Its ID is in the error. In Python, with the response body parsed into `body`:

```python
details = body["error"]["details"]
if details["error_code"] == "domain_already_exists":
    existing_id = details["domain_id"]
```

*I was adding an entry. Is there anything to repair?*

No. The entry that is already there has the effect that you wanted, so keep `existing_id` and use that entry.

*What if I was updating one?*

Then your entry is unchanged and goes on allowing or blocking what it did before the request. Decide whether the existing entry takes over its role. If it does, delete the entry that you were trying to update.

*My next add failed with a `400` and "the bundle holds as many Bundle Domains as it can". Is that related?*

That is a different code, `domain_limit_exceeded`: the Bundle has reached its domain limit. You can delete an entry to make room. You can also add the host to an entry that already has the action, ports, methods, and paths that you need.